Printing a conference badge twice wastes a lanyard; an event company's agent managed to print one attendee's three times. Its client ran every call named in every pause notice, and it also forgot everything whenever the laptop at the desk restarted.

The agent uses a Claude Managed Agents session created with async tools (`async_tools={"type": "enabled"}`), in which it keeps working while calls run. Several idle events in such a session can list the same call, including one the client has already started.

Running each call once takes two records. The client stores the call's event ID before starting the tool, and stores the result before sending it. Both go into storage that outlives the client, such as a database, because an in-memory set is lost on restart. A listed call whose ID is already on record isn't started again.